**`CLAUDE_CODE_GIT_BASH_PATH` before v2.1.219**

`CLAUDE_CODE_GIT_BASH_PATH`, the Windows-only variable that gives Claude Code the path to the Git Bash executable, handled bad values differently before v2.1.219. A path that didn't exist made Claude Code exit at startup. A path to any existing file was used as the shell, with no check that the file was bash or sh. Since v2.1.219, Claude Code ignores a missing path, or a file not named `bash.exe`, `sh.exe`, `bash` or `sh`, and auto-detects Git Bash instead.